**`joinMeeting` and `startMeeting` on Android (Zoom Meeting SDK React Native wrapper)**

`joinMeeting` and `startMeeting` are two calls handled by the Android bridge, the native Android side of the Zoom Meeting SDK React Native wrapper. On that bridge, both of them resolve numeric result codes, so the value that comes back is a number. This description comes from the native bridge notes in the Zoom plugin, a partner-built Claude plugin for planning, building and debugging Zoom integrations, found in the anthropics/knowledge-work-plugins GitHub repository.